According to Anthropic's Founder's Playbook, organic growth has a ceiling, and most startups hit it in the Scale phase. Growth in the Idea, MVP and Launch stages often originates from founder-led selling, which ranges from a well-timed Product Hunt post to personal relationships with early customers. The guide gives signs that the limit has arrived: flattening user curves, rising customer acquisition costs, and a pipeline that only moves when the founder is personally involved.